Every month Dev runs another round of interviews for a language-learning app, and every month he starts the same way in Claude Cowork. He points Claude at the study folder, explains his discussion guide again and retypes the list of categories that his team uses to tag observations.

For someone who runs studies regularly, the better setup is a project created from the study folder. That folder is the one on his machine holding the raw transcripts, the discussion guide and the participant roster, which he has given Claude access to in the Claude desktop app. Once Dev creates a project from it, his guide, his taxonomy (that list of tagging categories) and memory stay attached. Claude reads the transcripts from the folder and writes the themed findings doc back to it.